**Reference card: limits, models and retention for the Managed Agents MCP connector**

The MCP connector is the beta feature of Claude Managed Agents that attaches remote Model Context Protocol (MCP) servers to an agent through the `mcp_servers` array.

*Numbers*

- Servers per agent: 20 at most.
- Length of a server's `url`: up to 2,048 characters.
- Length of a server's `name`: between 1 and 255 characters.

*What the name does.* No two servers in one agent may share a `name`. The matching `mcp_toolset` entry in `tools` repeats it as `mcp_server_name`, and MCP tool events in the session event stream carry it.

*Supported Claude 4-series models.* There are six. Four are Opus models: claude-opus-4-5-20251101, claude-opus-4-6, claude-opus-4-7 and claude-opus-4-8. The other two are claude-sonnet-4-6 and claude-haiku-4-5-20251001.

*Other supported models.* The connector also works with these fourteen:

- claude-fable-5, claude-fable-5-1 and claude-fable-5-2
- claude-mythos-preview, claude-mythos-5, claude-mythos-5-1 and claude-mythos-5-2
- claude-opus-5, claude-opus-5-5 and claude-opus-5-6
- claude-sonnet-5, claude-sonnet-5-5 and claude-sonnet-5-6
- claude-haiku-5-5

*Data retention.* A Managed Agents session is a stateful resource, which means its transcript persists until you delete it. The MCP connector is not eligible for ZDR (zero data retention), with one exception: self-hosted Managed Agents under Legacy ZDR.

*Quick use.* An agent on claude-sonnet-4-6 with 12 uniquely named servers fits the limits. An agent with 21 servers exceeds the cap, whichever supported model it uses.